# Choosing a route into Runway

Runway offers Runway Creative, an AI platform for making and editing video, images and audio, with a Claude-powered agent called Runway Agent. What to do first depends on what you already have.

**You have a product and an audience, but no ads yet.** Create from a brief. You describe the product and the people it is meant for. Runway's Claude Marketplace listing says that Runway Agent then finds the angle and builds ads, product videos and social posts, with sizing for every placement.

**You have a piece that needs changes.** Edit by asking. You tell Runway Agent what should be different, and it revises the piece. The listing's own examples of such requests are "a punchier opening, a different voiceover or a new look."

**You have an animation in Claude Motion.** Export it to Runway. Three things can be added there: generated footage, voiceover and music. This is how work that was started in Claude gets finished in Runway.

**Your organization has not bought Runway yet.** Go through the Claude Marketplace, where Runway appears as a creative AI platform powered by Claude and the listing offers a "Request to buy" option. Check whether your organization has an existing Anthropic commitment, because if it does, that commitment can be applied to the Runway purchase. The listing also invites organizations to contact its team to find the right path.